**Enabled or disabled: the enforcement type for an IP allowlist**

Enforcement of an organization's IP allowlist, its list of IP ranges, has two alternatives in the beta IP Allowlist reference of the Claude API: enabled and disabled. Each alternative has its own type:

```
BetaIPAllowlistEnforcementEnabled
BetaIPAllowlistEnforcementDisabled
```

Code that deals with either case is working with the type that combines the two, whose name is `BetaIPAllowlistEnforcement`.